**Why the copilot-kit-ag-ui server refuses to start without an agent identity**

A boot failure in Anthropic's copilot-kit-ag-ui finance assistant demo is intentional when the server cannot tell which agent to use. The `verify` skill in this claude-quickstarts demo lists two fixes, and either is enough. One is to set `ANTHROPIC_ENVIRONMENT_ID`, `ANTHROPIC_AGENT_ID` and `ANTHROPIC_AGENT_VERSION`. The other is to provision with the `ant` CLI:

```sh
ant apply agents environments
```

That command records the environment and agent IDs in `claude-lock.json`.